Every board deck that a chief of staff prepares opens with the company name and a line giving the presentation title and date, and he wants that first page built the same way each time. The SKILL.md template in the ppt-template-creator skill (financial-analysis plugin, Anthropic's anthropics/financial-services repository) includes a cover slide example for this. It adds a slide from the cover layout, then fills the title and subtitle placeholders by matching their `placeholder_format.idx` values. `[COVER_IDX]`, `[TITLE_IDX]` and `[SUBTITLE_IDX]` are bracketed values that get replaced with numbers from the analysis of his template, because placeholder idx values differ from one template to another.

```python
slide = prs.slides.add_slide(prs.slide_layouts[[COVER_IDX]])
for shape in slide.shapes:
    if hasattr(shape, 'placeholder_format'):
        idx = shape.placeholder_format.idx
        if idx == [TITLE_IDX]:
            shape.text = "Company Name"
        elif idx == [SUBTITLE_IDX]:
            shape.text = "Presentation Title | Date"
```